For managing meetings, transcripts, highlights and insights that come from the MeetGeek.ai meeting assistant, the Claude marketplace lists an MCP server built for integration with the MeetGeek API. The server makes those meeting materials available through a set of tools. The entry appears under the name MeetGeek, and the fuller product name given on the page is MeetGeek MCP Server.